ThunderPhone is a voice AI platform for phone agents, meaning AI agents that answer and place real telephone calls. Its connector appears in the Claude marketplace on claude.com, and adding it gives Claude access to the user's ThunderPhone workspace. From there Claude can build, test and run AI phone agents: creating agents, getting numbers, placing calls, running test suites and campaigns, and reviewing recordings and transcripts.